An event producer checks project updates on her phone backstage, in dim light, while her assistant reads the same updates on a wide monitor in a bright office. She asks whether one status page will display properly for both of them.

The page that the Project Artifact plugin generates is fully responsive, so its layout adapts to different screen sizes, and it supports both light and dark mode. It is a self-contained HTML page: all styles are embedded inline, and it has no external dependencies. The plugin publishes that one page as a claude.ai artifact, and the producer and her assistant open the same link on their different devices.